Ranking projects by list-price value or by estimated overage spend is possible only for a date range opened with `starting_date`; otherwise rows sort by project ID. A 400 comes back for an unsupported sort field, and also when a grouped request, or one filtered on `rbac_group_id` or `user_id`, names `project_id` explicitly or gives `order` alone. These rules govern `order_by` (`project_id`, `attributed_list_price`, `estimated_overage_spend`) on Get Project Usage, a beta Claude API endpoint for Claude Enterprise keys with the `read:analytics` scope.

```
GET /v1/organizations/analytics/projects?starting_date=2026-02-01&group_by[]=user_id&order_by=attributed_list_price
```